**`MCP_INSPECTOR_SECRET_FILE` and the file store's location**

`MCP_INSPECTOR_SECRET_FILE` sets the path of the MCP Inspector's file secret store, the file that holds credentials when the `file` store is active, and it outranks every other setting for that path. When it is unset, the Inspector uses `secrets.json` inside `MCP_STORAGE_DIR`, provided that variable is set. With neither variable set, the path is `~/.mcp-inspector/secrets.json`. That default file is a sibling of the storage directory `~/.mcp-inspector/storage` and is not placed within it.